**Q: My Zoom Mail client needs to send conversation threads to the trash. That's a delete, so I'd request `email:delete:thread`, wouldn't I?**

No. The granular OAuth scopes reference in the partner-built Zoom plugin, from Anthropic's knowledge-work-plugins repository, treats trashing as a write action. Moving a thread to the TRASH folder uses `email:write:trash_thread`, and moving it back out uses `email:write:untrash_thread`. The scope `email:delete:thread` belongs to a different endpoint, "Delete an existing email thread".

The remaining thread endpoints are `email:read:thread` to get a specified thread, `email:read:list_threads` to list threads from the mailbox, and `email:write:thread` to update a thread. All six thread scopes also have an `:admin` variant, such as `email:write:trash_thread:admin`.